A team lead at a game studio counts how often developers point Claude Code at files with `@`, and her dashboard total looks lower than what she sees over people's shoulders. One artist attached a PDF with `@` three times that morning and nothing showed up.

The count comes from Claude Code's OpenTelemetry export, which logs an event named `claude_code.at_mention` when it resolves an `@`-mention in a prompt. That event is not a complete tally. Several early-exit paths return without logging: permission denials, oversized files, PDF reference attachments, and directory listing failures. The artist's PDF attachments fall into that group, so the missing rows are expected. She can keep using `claude_code.at_mention` to study mention habits, but should label the chart as a lower bound.